**What reviews Claude's actions in a Slack session**

Before Claude carries out an action in a Claude Tag session, such as a deployment to a staging cluster, a permission checker looks at it. The checker is able to flag the step or halt it. This action-by-action review comes from the mode that Claude Tag uses for its sessions, which is called auto mode.